Who wrote the text decides where it goes in an agentic loop on Claude Sonnet 5.5 or Claude Haiku 5.5. Words typed by the user while Claude was working follow the final `tool_result` as a `text` block within the same `user` message. A reminder or other notice from the application comes next, in a separate mid-conversation system message of the Claude Messages API. Never combine the two in one block.

```json
[
  {
    "role": "user",
    "content": [
      { "type": "tool_result", "tool_use_id": "toolu_01", "content": "12 passed, 0 failed" },
      { "type": "text", "text": "Also update the changelog before you finish." }
    ]
  },
  { "role": "system", "content": "The remaining token budget is now 20,000 tokens." }
]
```